**No runner, just `client.Messages.New`. What do I have to do myself for tool calls?**

Four jobs fall to you in a manual tool loop with the Claude API's Go SDK. First, define each tool with `ToolParam`, whose input schema uses a map and needs no struct tags:

```go
addTool := anthropic.ToolParam{
    Name:        "add",
    Description: anthropic.String("Add two integers"),
    InputSchema: anthropic.ToolInputSchemaParam{
        Properties: map[string]any{
            "a": map[string]any{"type": "integer"},
            "b": map[string]any{"type": "integer"},
        },
    },
}
tools := []anthropic.ToolUnionParam{{OfTool: &addTool}}
```

Second, check `StopReason` on each response to learn why Claude stopped. Third, execute the requested tools in your own code. Fourth, feed the outputs back to the model as `tool_result` blocks. The beta tool runner (`BetaToolRunner`) automates this cycle when you don't need that control.